Setting up Vertex AI, making a request to Claude and holding multi-turn conversations are among the first things taught in Claude Academy's course "Claude with Google Cloud's Vertex AI". The same opening block begins with how to access the API and continues with system prompts, temperature, response streaming, controlling model output and structured data. These lessons make up the module named "Accessing Claude with the API".